Because a scheduled or CI job can't start Claude Code once its Enterprise Admin Console organization sign-in has ended, someone has to either refresh that sign-in or stop depending on it. Refreshing means signing in again in the job's account roughly every three weeks, with `claude auth login`. Dropping the dependency means putting a provider and managed settings on the job's computer so that it runs without the sign-in, after signing the account out with `claude auth logout`.